Faster, redesigned processes sit at one end of the results Anthropic wants engineers to deliver with Claude, and new products and services sit at the other. Both are meant to come from agentic systems that change the way a business runs. Anthropic names such systems as the goal of the Frontier Deployed Engineer Residency, which is part of Claude Frontier Academy.